**Where do I configure EFS storage for a Bedrock platform?**

*I found EFS storage setup steps for Claude Platform, but our customers' traffic goes through Amazon Bedrock. Do I use those?*

For an Enterprise Frontier Safeguards (EFS) platform on Amazon Bedrock, storage is set up through AWS instead. You save the bucket and key on each end customer's project rather than on your account. Supply the key's ARN, the bucket's ARN and the ID of the account that owns the bucket:

```bash
aws bedrock put-project-data-retention-storage \
  --project-identifier "$PROJECT_ID" \
  --model-provider anthropic \
  --storage-destination customer_managed \
  --storage-configuration "kmsKeyArn=arn:aws:kms:us-east-1:111122223333:key/1234abcd-12ab-34cd-56ef-1234567890ab,s3BucketArn=arn:aws:s3:::amzn-s3-demo-bucket,s3BucketOwner=111122223333" \
  --region us-east-1
```

A `ConflictException` means that Anthropic's approval hasn't reached AWS yet, so retry in a few minutes.